**Q: I once lost an afternoon to a typo in a Helm values file. Does cma-sandboxes guard against that, and where's the full list of settings?**

It covers both. The cma-sandboxes Helm chart in anthropics/anthropic-cli ships `values.schema.json`, which refuses a misspelled key. If you meant `egress.clusterCIDRs` and typed the key wrong, the schema rejects it.

For the list of settings, read the chart's `values.yaml`, which documents every one of them, including `platform`, `environment.secretName`, `tls.secretName` and `image.tag`. When a key is refused, compare your spelling with the name in `values.yaml`. The chart's `examples/` directory also has one worked values file per platform, which is a convenient base to copy from when you write your own.